**Q: Does writing `output_config={"effort": "medium"}` change anything on Claude Haiku 5.5 compared with not sending it?**

No. In the Messages API, setting effort (the control for how many tokens Claude spends) to the model's default produces exactly the same behavior as omitting the parameter, and `medium` is Claude Haiku 5.5's default. Four models default to `medium`: Claude Opus 5.6, Claude Opus 5.5, Claude Sonnet 5.6 and Claude Haiku 5.5. Every other model that supports effort defaults to `high`. The same line therefore does change things elsewhere. On Claude Opus 5 or Claude Fable 5.2, which default to `high`, sending `medium` lowers effort by one level.